Seeing two developer tools windows in Claude Desktop is expected: one belongs to the app title bar window and the other to the main content window. They are Chrome DevTools, used for client-side debugging of Model Context Protocol (MCP) integrations. After `allowDevTools` has been set to true in `developer_settings.json`, Windows users bring them up with `Ctrl+Alt+I`, and macOS users press `Command-Option-I`.